The Claude Tag API (beta, Claude Enterprise organizations only) supports a three-step settings sync from version control. Key the configuration by Slack's own IDs, find each channel by them, and set up any missing channel. Compare each returned channel's stored values with the configuration. Send the differing settings and clear those the configuration doesn't declare, except for the reply mode and a restricted runner pool environment. A sync can end running sessions or let Claude answer where it didn't before. The lookup in Python:

```python
client = anthropic.Anthropic()

page = client.beta.organization.claude_tag.slack_channels.list(
    slack_workspace_id="T01ABCD2EFG",
    slack_channel_id="C05HJKL6MNP",
)
```